**I heard TAMKO put its Six Sigma people in charge of AI. Is that right, and why them?**

That's right. TAMKO Building Products, whose culture has long been built on Six Sigma, a quality approach that uses data to fight variation in manufacturing, turned its Six Sigma black belts into AI and Six Sigma leads. CEO David Humphreys described the black belts as mostly quantitative people and said they got the role because they were the best equipped to drive AI. Alongside them, TAMKO's AI Operations Task Force goes plant by plant and works with engineers and operators.